For each uploaded receipt, an expense app asks Claude for two things: the total as a number, and a short friendly note explaining the spending pattern. The developer runs 40 receipts through it, scrolls through the outputs and calls them fine, which leaves nothing to compare after the next prompt change.

An eval of a Claude app has to turn the output for every input into a score or a pass/fail. The grading method should match the output's shape, and the deciding question is whether the output space is constrained or open-ended.

The total is constrained, so a programmatic check such as exact match measures the answer itself and is deterministic and free. The note is free-form prose with many valid phrasings, where such a check would be brittle, so it goes to a judge. One option is pairwise blind comparison, in which the judge picks the better of two candidate outputs.